`onLiveTranscriptionMsgInfoReceived` and `onOriginalLanguageMsgReceived` treat complete messages differently in the Zoom plugin's Windows Meeting SDK captions example. The first prints the text after `[Transcription]` and, when the application supplied a transcription callback, forwards the wide string and speaker ID to `m_onTranscription`. The second prints the untranslated text after `[Original]` and invokes no callback at all. The forwarding step in the first method reads:

```cpp
std::cout << "[Transcription] " << utf8 << std::endl;

if (m_onTranscription) {
    m_onTranscription(wstr, speakerId);
}
```